Socket, the plugin in the Claude marketplace that scans dependencies through a Model Context Protocol (MCP) server, has a short tool list. Under the heading "Tools," its listing at claude.com/marketplace/plugins/socket names a single entry, `depscore`. No other tool appears there, and the entry gives only the name.